Plugin hooks in Claude Code 2.1.290 handle long text differently: it is clipped and logged, where before it was refused or dropped silently. That version also changed `$.process.spawn` for mods. If another mod denies the call after the child process has already run, what the call rejects with now says that the call ran and that a plugin withheld its result.